**Which headers does the Compliance API's list-organizations call take? Is `x-api-key` mandatory?**

`x-api-key` is optional on this endpoint. `GET /v1/compliance/organizations` in Anthropic's Compliance API takes two headers, both strings: `anthropic-version`, and the optional `x-api-key`. A request can leave `x-api-key` out and carry the compliance API key in an `Authorization` header as a bearer token, as this call does while setting `anthropic-version` to `2026-10-21`:

```bash
curl https://api.anthropic.com/v1/compliance/organizations \
    -H 'anthropic-version: 2026-10-21' \
    -H "Authorization: Bearer $ANTHROPIC_COMPLIANCE_API_KEY"
```